Rebuilding the tool list each turn from whatever happens to be online makes the request drift, and Claude API models with preserved thinking (Claude Mythos 5.2, Claude Haiku 5.5 and others) then drop earlier reasoning or fail the request. When the tools are few and known in advance, all of them can be declared up front and the saved array replayed unedited on every request. Those that might not be ready get `defer_loading: true`, though not all can be deferred without risking a 400. Requests that include the tool search tool are an exception: there a tool is added only once available.